A backend developer keeps finding that Claude wraps up a coding session without ever running the test suite, and she wants a ready-made guard she can start from. The hookify plugin, in Anthropic's claude-plugins-official GitHub repository, includes an example for this case. Hookify creates hooks from lightweight markdown configuration files, so she does not have to edit a `hooks.json` file.

The example rule is named `require-tests-run`, and it lives at this path:

```
plugins/hookify/examples/require-tests-stop.local.md
```

The file name and the rule name differ, so she looks for `require-tests-stop.local.md` on disk and finds `require-tests-run` inside it. The rule blocks Claude from stopping if no test commands appear in the transcript. It ships with `enabled: false`, and its note says to enable it only when strict test enforcement is wanted.